A backend developer is building several indexes and query engines in one LlamaIndex script. She has started threading her model objects through every function call and would rather declare them once near the top.

LlamaIndex's `Settings` object is what the Claude Cookbook recipe for `SubQuestionQueryEngine` (published March 1, 2024) uses for this. The Python code creates Claude Opus 5.5 as the LLM and a Hugging Face embedding model, then assigns both along with a chunk size of 512:

```python
from llama_index.core import Settings
from llama_index.embeddings.huggingface import HuggingFaceEmbedding
from llama_index.llms.anthropic import Anthropic

llm = Anthropic(model="claude-opus-5-5")
embed_model = HuggingFaceEmbedding(model_name="BAAI/bge-base-en-v1.5")

Settings.llm = llm
Settings.embed_model = embed_model
Settings.chunk_size = 512
```

The recipe's later calls to `VectorStoreIndex.from_documents`, `as_query_engine` and `SubQuestionQueryEngine.from_defaults` receive no LLM or embedding model argument.